The search skill in Anthropic's enterprise-search plugin, kept in the anthropics/knowledge-work-plugins GitHub repository at `enterprise-search/skills/search/SKILL.md`, has a seventh instruction step titled "Handle Edge Cases". That step covers three situations. The first is an ambiguous query that could mean multiple things. The second is a search that returns no results. The third is partial results, where some of the connected sources, such as chat, email or cloud storage, failed during the search. Each case comes with a sample or template response for Claude.